**How can I separate Outlook conversations from Excel ones when exporting Claude for Microsoft 365 sessions through the Compliance API?**

Read the `product_surface` value, which identifies the product in responses. Claude for Microsoft 365, the set of Claude add-ins for Excel, PowerPoint, Word, and Outlook, uses these labels:

```
office_agents/excel
office_agents/powerpoint
office_agents/word
office_agents/outlook
```

All four come from the local session endpoints at `/v1/compliance/apps/sessions/local`, whether the add-in ran in the Microsoft 365 desktop apps or the web apps, and coverage is stable. A bare `office_agents` value doesn't name the app and can also come from the Google add-ins. In Claude Enterprise organizations with HIPAA readiness enabled, these sessions aren't returned, because only Cowork and Claude Code local sessions are.